The `start` skill, invoked as `/start`, belongs to Anthropic's productivity plugin in the anthropics/knowledge-work-plugins GitHub repository. It initializes the plugin's task system and memory system and then opens the unified dashboard. Its description lists three occasions for using it: setting up the plugin for the first time, bootstrapping working memory from an existing task list, and decoding the shorthand a person uses in their todos, such as nicknames, acronyms and project codenames.